An invoice-matching agent on the Claude API has been tuned for weeks: lower effort, a different model, thinking turned off where accepted. Typical jobs now finish quickly, yet about one in a hundred still drags on, and the dashboard's worst-case line has no ceiling.

Those levers shorten the typical task and its p90 (the time within which 90 percent of tasks finish). None of them bounds the slowest tasks, the p99.

Bounding the tail is the job of another group of levers: limits, retries and hedges. Limits include `max_tokens` on a response, a cap on calls per task and a task timeout, along with counts the model can see, such as a task budget or elapsed time. The developer should find out why the slow invoices are slow, then choose from this group.